**`type`, `key` and `hold_key` make `confirm` mandatory**

`type`, `key` and `hold_key`, the keyboard tools of the beta computer toolset in the Claude Python and TypeScript SDKs, bring a requirement with them. Once your driver class implements any of them, it needs `confirm`, a callable that approves or refuses each call. Leave it out and the constructor raises a configuration error. The one exception is when `configs` turns those tools off. Below, `MyDesktop` is your driver class, `display` your desktop wrapper, and `askUser` your own prompt function.

```typescript
const desktop = new MyDesktop(display, {
  confirm: (ctx) => askUser(`Allow the "${ctx.member}" tool?`)
});
```